A field sales rep leaves a laptop in a taxi. The developer of the company's incident bot wants one command that cuts the Claude sessions while the rep stays in the Claude Enterprise organization.

The Admin API can sign a member out everywhere without removing them, a capability in beta. Create a key with `write:members` and `read:members` before any incident. Once the person is signed out of the identity provider or disabled there, look them up by email, shown here in Python:

```python
client = anthropic.Anthropic()

users = client.organization.users.list(email="jane@example.com")

for user in users:
    print(f"{user.id}: {user.email} ({user.role})")
```

Email matching tolerates variants of the same address, so the bot should confirm that the result is the right person. It then calls `POST /v1/organizations/users/{user_id}/sign_out` with that member's `id`.